A clinical project manager was called away halfway through drafting a study plan on Friday. On Monday she cannot recall how far she got and does not want to start over. The clinical-trial-protocol-skill in Anthropic's anthropics/life-sciences repository stores its progress as waypoints, which are JSON and Markdown files kept in a `waypoints/` directory. If the skill is interrupted, restarting it automatically resumes from the last completed step. When `waypoints/intervention_metadata.json` exists at startup, the welcome message also shows the protocol in progress:

```
✓ Found existing protocol in progress: [Intervention Name]
  Type: [Device/Drug]
  Completed: [List of completed steps]
  Next: [Next step to execute]
```

She restarts the skill and reads four things there: the intervention name, whether it is a device or a drug, the finished steps and the step that comes next.